**`BetaUserProfile`**

`BetaUserProfile` is the object that the Claude API returns from Get User Profile, the beta endpoint at `GET /v1/user_profiles/{user_profile_id}`. It is a record of an entity that a platform serves through the API. That entity can be an end-user of the platform's own product, or it can be a company to which the platform resells Claude access. The object describes the party being served, and the platform retrieves it by ID.